"Can you fix this bug? This is the behavior I'm seeing" was the request that let Anthropic's Product Engineering team take on bugs in codebases they did not know. They reviewed the fix that came back and needed no help from other engineering teams. The same tool told them which files to look at for a bug fix, a feature or an analysis. Anthropic's July 24, 2025 article identified that tool as Claude Code, which the team called their "first stop" for any programming task.